The **Enterprise Frontier Safeguards** card in the Claude Console can't be selected for an existing workspace on **Legacy ZDR**. If your organization on Claude Models on Google Cloud (Anthropic managed) has a Legacy Zero Data Retention (ZDR) arrangement, use a new workspace for Enterprise Frontier Safeguards (EFS), which is in beta, and select the card as you create that workspace.